**Retrospective: three near misses while requesting EFS access on Google Cloud**

Our team serves Claude to end customers and set up Enterprise Frontier Safeguards (EFS, in beta, or Preview in Google Cloud's terms) on Claude models on Google Cloud (Google managed). Review caught three mistakes before they took effect.

**The live project.** The first plan named the project that carries our production traffic. Requests from such a project can be refused during setup, so we switched to one that has no production traffic and serves only end customers with EFS.

**The wrong organization.** An engineer opened the Verification Portal (portal.anthropic.com) while signed in to a different Anthropic organization of ours. A platform can't unlink a project on its own, so we stopped and changed the sign-in. The link itself went through **Linked accounts**, **Link account** and **Google Cloud**. We entered the project ID, ran the gcloud commands that the portal displayed, clicked **I've granted access**, chose **Customer use** and clicked **Verify**.

**The wrong identifier.** Our draft approval request reused the project ID. The Anthropic account team needs the project number of each project that will call Claude with EFS:

```bash
gcloud projects describe PROJECT_ID --format='value(projectNumber)'
```

The corrected message also gave our organization's name and said whether we would bring our own encryption key.

**The sequence we followed, once:**

1. Link every project in use, including our separate bucket project. A separate key project would need linking too.
2. Request approval from the account team.
3. Accept the EFS terms for customer use when they ask.
4. Receive the Terraform module for the buckets after approval.